**My understanding is that if the sample size script crashes, the clinical-trial-protocol skill just leaves the enrollment number blank. Is that what happens?**

No, the skill defines a fallback. When `scripts/sample_size_calculator.py` fails, the clinical-trial-protocol skill in Anthropic's anthropics/healthcare repository tells Claude to use a pattern-based approach: look at the similar trials found in the Step 1 research and base the enrollment target on their enrollment numbers. Claude must also add a prominent disclaimer that lists those trials by their NCT numbers:

"Sample size calculation could not be performed. Enrollment target based on similar trials: [NCT numbers]. Requires biostatistician review and validation."

A target produced this way is borrowed from other studies rather than calculated, and a biostatistician has to review and validate it.